**My Claude prompt analyzes acquisition reports, and I don't want gaps in a report filled with confident guesses. Is there a simple fix?**

Give Claude explicit permission to admit uncertainty. This technique can drastically reduce false information. State when Claude should decline to answer and supply the sentence to use:

```text
As our M&A advisor, analyze this report on the potential acquisition of AcmeCo by ExampleCorp.

<report>
{{REPORT}}
</report>

Focus on financial projections, integration risks, and regulatory hurdles. If you're unsure about any aspect or if the report lacks necessary information, say "I don't have enough information to confidently assess this."
```

`{{REPORT}}` is a placeholder for your report's text. The last instruction names two triggers: Claude being unsure about an aspect, and the report lacking necessary information. In either case Claude is asked to say so.